`managed-agents-2026-04-01` is the beta header for Claude Managed Agents, the Claude Platform feature that replaces a hand-written agent loop with managed infrastructure. The header reflects the feature's release status, which is beta. In the Python SDK, the calls for agents and sessions sit under `client.beta`, as in `client.beta.agents.create()` and `client.beta.sessions.create()`.